An author keeps adding API notes and usage examples to an Agent Skill's main file until it reaches roughly 480 lines. This is the point to move material out: the API notes can go to `reference.md` and the examples to `examples.md`, with pointers left behind so that Claude reads them as needed. The trigger for the split is Anthropic's guidance on length, which says to keep the `SKILL.md` body under 500 lines for optimal performance and to separate content when approaching that limit.